**Q: Our Claude Opus agent on Managed Agents sends copies of itself off to read piles of web pages, and the bill reflects it. Where's the sensible place to save?**

Move that reading to a cheaper model. Delegated research is mostly searching, reading and extracting, which means many input tokens and little hard reasoning. Copies made through a `{"type": "self"}` roster entry use the coordinator's own model, so at present the large model is doing all of it.

In a Claude Managed Agents multiagent session (beta), split the roles instead. A worker on a smaller model, such as Claude Haiku 5.5, does the bulk reading, billed at that model's rates. The coordinator, on `claude-opus-5-6` for example, spends its tokens on planning, checking and synthesis.